**Why a help center summary might show two deadlines**

Suppose a shop's app sends Claude two unlabeled returns policies, one allowing 30 days and one allowing 45 days, and asks for a summary of the new text only. Nothing in the prompt says which policy is new, so Claude might play it safe and cover both. Help center visitors would then read two different deadlines for returning an item. The fix on Claude Platform is to label the similar parts with XML tags, putting the earlier text in `<old_policy>` tags and the current text in `<new_policy>` tags.